**`ca.crt` versus `tls.crt` in a manual MCP tunnel install**

`ca.crt` and `tls.crt` are the two RSA 2048 certificates produced in the manual Docker Compose flow for MCP tunnels on Claude Platform (research preview).

| File | Key | Subject | Signed by | Validity |
|---|---|---|---|---|
| `data/ca.crt` | `data/ca.key` | `CN=mcp-tunnel-ca` | itself | 3650 days |
| `data/tls.crt` | `data/tls.key` | `CN=${TUNNEL_DOMAIN}` | the CA | 90 days |

`data/ca.crt` is the file to register in the Claude Console. The proxy config references `tls.crt` and `tls.key`.